**Q: Our approval queue is empty since we added Anthropic's payments block to the Claude agent. Its one payment tool pauses for human sign-off, so why is nothing arriving?**

The setup has a built-in conflict. A person sees the request only when Claude calls that tool, but the full payments and financial records block in your system prompt tells Claude never to initiate or send a payment itself, which means not calling it. Two fixes exist. You can add a separate tool that only requests or queues the payment for a person to release. Alternatively, treat the agent as one meant to pay: remove the two sentences that begin `Never initiate` and `Prepare the payment request`, and have a person approve each payment call.